On `/v1/organizations/rate_limits`, the organization endpoint of the Claude Rate Limits API, a `model` value that belongs to no rate limit group produces a 404 error. A rate limit group is the unit that each response entry represents, and a model group lists its model IDs and aliases in `models`. Every model that the organization has access to matches its group, so for those models the lookup returns the entry that contains them.